Never name a local path after the filename reported for a Claude Managed Agents output file, because that string is untrusted. The file's ID serves both purposes in Python: it selects the file to fetch and it names the local copy. Fetching is done by the beta method `client.beta.files.download`, and saving by `write_to_file`. In this example `f` is a downloadable entry from the session's file list.

```python
import os

out_dir = os.path.join("session_files", session.id)
os.makedirs(out_dir, exist_ok=True)

file_content = client.beta.files.download(f.id)
file_content.write_to_file(os.path.join(out_dir, f.id))
```